Fatima handles the budget for a small education company, while her colleague Leon writes the code that calls the Claude API. She wanted to know how much the company could spend. He wanted to know how fast the app could send requests. They had been researching the two questions separately.

Both answers come from the same place: the organization's usage tier. A usage tier is the level an organization occupies on the Claude API, and each tier has different spend limits and different rate limits. The rate limits are currently measured in requests per minute, input tokens per minute and output tokens per minute.

Because the tier defines both kinds of limit, a change of tier matters to Fatima's budget as well as Leon's throughput. They can view their organization's current tier and limits in the Claude Console and plan spending and traffic together.